**Migration plan: retiring the proxy behind an iOS language tutor**

*Today.* The app sends prompts to a small server we operate, which adds an API key and forwards them to the Claude API.

*Target.* The app talks to Claude directly using App Attest, which authenticates genuine iOS and macOS installations through Apple's App Attest service. No key goes into the app, the proxy is shut down, and usage is billed to our workspace.

*Constraints to accept before starting*

- Requests must go to the Claude API at `api.anthropic.com`. App Attest authentication is not available otherwise.
- The feature is used through the Claude for Foundation Models Swift package. The package is in beta and needs the OS 27 betas, and its APIs might change, so the schedule leaves room for rework.

*Work items*

1. **Registration.** Someone with the admin role in our Claude Console organization opens `platform.claude.com/keys/app-integrations` and clicks **Create app integration**. They need a name, the workspace to bill, our Apple Developer Team ID, and one or more bundle IDs, up to a limit of 32.
2. **Attestation and token refresh.** No ticket is needed. The package performs attestation the first time the app uses Claude on a device and obtains new tokens when earlier ones expire.
3. **Testing.** App Attest requires a physical device with a Secure Enclave. Work done in the Simulator continues with an API key, and verification of the App Attest path moves to real hardware.
4. **Shutdown.** The proxy stays up until installed versions that depend on it have been replaced by the new build.